**What's the right way to send a per-turn reminder when preserved thinking is in play?**

Only append. Preserved thinking on the Claude API checks that history before a replayed `thinking` block is unchanged, so a reminder that was sent has to stay in the messages you replay.

The beta form is a turn-scoped system message: a `role: "system"` message with `clear_at: "next_user_message"`. Append it after the tool results, and keep every earlier copy where it was.

Without the beta, place a text block after the `tool_result` blocks, and leave that block in the history on later requests.

One model-specific limit applies: on Claude Sonnet 5.5, don't send either form after every tool result.